**Security review flagged the eval viewer I wrote for our Claude app. It only displays log lines, so what could go wrong?**

Those log lines contain text that other people wrote. When eval inputs for a Claude-powered app come from production transcripts, support tickets or logs, treat their text as untrusted. If your viewer interpolates it into HTML that you wrote yourself, the browser can read embedded markup as code, and a `<script>` tag sitting in a support ticket ends up running in the browser of whoever reviews the cases. Drop the ad-hoc page. Show the cases in a markdown file, or route them through the report builder of the Claude API skill's build-eval workflow, which escapes, sanitizes and sandboxes case text.